Batch jobs that move from Claude Opus 5.5 to Claude Opus 5.6 should not assume that 300k-token outputs carry over, since Opus 5.6 is absent from the models listed for them. The list has Claude Opus 5.5, Opus 5, Sonnet 5.5, Sonnet 5, Haiku 5.5, Opus 4.8, Opus 4.7, Opus 4.6 and Sonnet 4.6. On these models, Message Batches API requests get up to 300k output tokens by using a beta header, `output-300k-2026-03-24`.